The `legal-builder-hub` cold-start-interview skill, in the anthropics/claude-for-legal repository, tells Claude to assume an answer already exists somewhere. For information that is probably written down, such as a company description, playbook, escalation matrix, style guide, handbook, jurisdiction list or matter portfolio, Claude prompts for a link or a paste before asking the user to type it from memory. The default ask for anything longer than a sentence is "Paste a link or a doc, or give me the short version."